**Q: Aren't Claude in Chrome and Computer access the same switch? I figured CMEK on Claude Enterprise disables both.**

They are separate, and customer-managed encryption keys (CMEK) treat them differently.

**Claude in Chrome** lets Claude use a member's browser. It is encrypted with your key, and you reach its setting from the Claude in Chrome item under **Organization settings** in claude.ai (claude.ai/admin-settings/browser-extension).

**Computer access** lets Claude use a member's computer in cloud runs of scheduled tasks and in chats on the web or in the mobile apps. Under CMEK it is off, and you can't turn the setting on. That setting doesn't govern chats in Claude Desktop on that computer.